NDAs arrive all day at the retailer where Ben manages legal intake, and he spends each morning checking which files are new. A scheduled task in Claude Cowork can do that before his day starts. Ben opens **Scheduled** in the sidebar or asks Claude:

```
Set up a scheduled task for weekdays at 9am: run /review on every file in NDAs/Intake that wasn't there on the last run. Route cleared NDAs to DocuSign for signature and move them to NDAs/Processed. For anything with exceptions, write the triage card to NDAs/Exceptions and post the list to #legal-nda-review in Slack so counsel picks it up.
```

Here `/review` is his customized version of the Commercial Legal plugin skill that checks agreements against a playbook. The cleared file moves to NDAs/Processed, while the executed copy lands wherever his DocuSign envelope settings already send it.